**How do I tell where and when a bid came in on a claude-for-manufacturing supplier bid record?**

Four required fields in the plugin's supplier-bid contract cover provenance. `received_via` gives the channel, one of `email`, `pdf`, `spreadsheet` or `pasted`. `source_ref` locates the bid: a file name and page, a sheet and row, or an email subject and date. `received_at` is a timestamp with zone taken from the email header or the file, and when nothing dates the bid it is null with the reason given. `ingested_at`, also a timestamp with zone, marks when the record itself was written.